Aiko, an engineer at a farm-supply cooperative, has Kotlin code that yields a list of formatted weather warnings, one string each. She needs to hand them back to Claude and is unsure what shape the answer has to take.

A tool handler in the Model Context Protocol (MCP) Kotlin SDK, meaning the lambda given to `server.addTool`, delivers a successful result as a `CallToolResult`. Its `content` is a list of `TextContent` items. Because Aiko already holds a `List<String>`, she maps it so that each string becomes one text item:

```kotlin
val alerts = httpClient.getAlerts(state)
CallToolResult(content = alerts.map { TextContent(it) })
```

In this code, `getAlerts` is her helper that queries the National Weather Service API and returns the strings. Three alerts produce three `TextContent` items. The `CallToolResult` is the lambda's last expression, which makes it the handler's return value.